**I'm about to write my first contribution to the Zoom plugin for Claude, and I'd love to know what "good" looks like before I start. What do they expect from the content and examples?**

The "Do" list under Quality Standards in the contributing guide for the partner-built Zoom plugin (anthropics/knowledge-work-plugins) sets out what you need. Verify all claims with official documentation, and link to official resources. Code examples should be working and tested, and they should stay simple and practical. Known limitations have to be documented prominently. In practice, if you add an example to one of the Zoom agent skills, you would test the code, check each statement against the official documentation, link to that documentation and put any known limitation where a reader will see it.